Animating a single still image with no speech does not require an image-to-video model, because one `--reference-image` passed to `seedance-2.0-r2v` covers that flow. The `quickdesign` skill, which teaches Claude to use QuickDesign's CLI, warns against this reasoning chain: "user wants to animate static images → image-to-video → therefore seedance-2.0-i2v". It calls that a silent regression driven by a misleading name. Choosing `seedance-2.0-i2v`, the skill says, gains nothing over the R2V default and gives up primitives that the next iteration might need.